**A configured server does not appear: what to check**

You added a local server to Claude Desktop, but it is absent from the app. Begin with a complete restart of Claude Desktop. If the server is still missing, inspect the configuration for syntax mistakes, then make sure each file path is valid and absolute instead of relative. The logs come next, since they can show why the connection fails. Finally, start the server by hand in a command line to see whether it reports errors. These steps apply to local Model Context Protocol (MCP) servers such as the Filesystem Server, which are configured in `claude_desktop_config.json`.